Vibecode, a platform for building apps from a phone by talking to Claude, reduced average app development cost from $50,000 to $100, according to Anthropic's case study. Traditional mobile development typically costs $10,000 to $50,000 or more by the same account. The case study also reports that Vibecode compressed the time from idea to App Store publication from months to under one hour.